**Decision guide: reading activity or changing a resource in `client.organization`**

In the Anthropic Python SDK, some organization resources can be changed and others can only be read. Match the need to the accessor.

**You want to see plugin activity.** Use `client.organization.analytics.plugins.list(**params)`. It calls GET /v1/organizations/analytics/plugins and returns `SyncPageCursor[AnalyticsPluginActivity]`, a cursor page of activity records.

**You want to see or change the plugins themselves.** Use `client.organization.plugins`, without `analytics`. Its `list(**params)` returns `SyncPageCursor[Plugin]`, and `create(**params)` sends POST /v1/organizations/plugins. Given a plugin ID, `retrieve(plugin_id, **params)` and `update(plugin_id, **params)` return a `Plugin` through GET and POST on /v1/organizations/plugins/{plugin_id}, and `delete(plugin_id)` returns a `DeletedPlugin` through DELETE. Both accessors end in `plugins.list`, so check the prefix.

**You want connector, skill or artifact activity.** Stay under `client.organization.analytics`. `connectors.list(**params)` yields `SyncPageCursor[AnalyticsConnectorActivity]` from GET /v1/organizations/analytics/connectors. `skills.list(**params)` yields `SyncPageCursor[AnalyticsSkillActivity]` from GET /v1/organizations/analytics/skills. `artifacts.list(**params)` yields `SyncPageCursor[AnalyticsArtifactActivity]` from GET /v1/organizations/analytics/artifacts.

**You want to inspect an RBAC (role-based access control) role.** `client.organization.rbac_roles.list(**params)` returns `SyncPageCursor[RBACRole]` from GET /v1/organizations/rbac_roles, and `retrieve(rbac_role_id)` returns one `RBACRole`. A role's permissions come from `rbac_roles.permissions.list(rbac_role_id, **params)`, which calls GET /v1/organizations/rbac_roles/{rbac_role_id}/permissions and returns `SyncPageCursor[RBACRolePermission]`.

**You want to create, edit or delete a role.** `client.organization.rbac_roles` has no method for that. It offers only the three read methods above.